An operations lead at a small investment firm has been asked by colleagues to add a crypto data tool to Claude, and before agreeing he wants a list of exactly what arrives with it.

For the Blockworks plugin for Claude, the list has four entries. The first is a connector named Blockworks, which connects to mcp.blockworks.com. The second is the crypto-research skill, which answers crypto questions with Blockworks data. The third is the `/research` command, which researches a crypto asset, protocol or topic and writes a cited brief. The fourth is the crypto-analyst agent, a research analyst for multi-part questions about assets, protocols and markets. He can pass those four names on to his colleagues as the contents of the plugin.